Details about a meeting are spread over several calls in the Zoom Apps SDK (`@zoom/appssdk`). The ID, topic and status come from `getMeetingContext()`. For the meeting's UUID an app calls `getMeetingUUID()`, and for the join link, `getMeetingJoinUrl()`, which return `{ meetingUUID }` and `{ joinUrl }`. The list of people, returned as `{ participants }`, is the job of `getMeetingParticipants()`. Cloud and local recording status are both reported by `getRecordingContext()`.

```javascript
await zoomSdk.getMeetingContext();
// { meetingID, meetingTopic, meetingStatus }
const { participants } = await zoomSdk.getMeetingParticipants();
// [{ participantId, participantUUID, screenName, role }]
await zoomSdk.getRecordingContext();
// { cloudRecordingStatus, localRecordingStatus }
```